Twelve city tour operators share one itinerary-writing backend, and its logs use an internal tenant number to tell them apart. The developer needs each Claude request to identify its operator to Anthropic as well.

Enterprise Frontier Safeguards (EFS), in beta on Claude Models on Google Cloud (Google managed), uses the `anthropic-user-profile-id` header for this. Every end customer has its own user profile, so an issue with one can be isolated from the rest. The Python SDK sets the header from the `user_profile_id` parameter:

```python
from anthropic import AnthropicVertex

client = AnthropicVertex(project_id="my-project", region="us")
profile_id = "uprof_011CZkZCu8hGbp5mYRQgUmz9"

message = client.messages.create(
    model="claude-fable-5-2",
    max_tokens=256,
    messages=[{"role": "user", "content": "Hello"}],
    user_profile_id=profile_id,
)
```

If the backend passes along headers that the operators send, it has to overwrite `anthropic-user-profile-id` with the profile ID stored for that operator.